**Q: When I open Claude in one Google Slides deck, can it look at everything else in my Drive?**

Not everything. Google restricts Claude for Google Workspace, the beta extension for Google Docs, Sheets, and Slides, to the single file it is opened in, with two exceptions.

The first is the Sheets permission for native Google charts. If you or your admin grants it, Claude can read, change and delete any spreadsheet you can open, from all three apps. That permission reaches spreadsheets only, not other kinds of Drive files.

The second is the Google Drive MCP. If you have it connected, Claude can use it to see other files. It is off by default.